**Avoiding reuse of a broader Agent Platform sign-in**

An earlier sign-in made for Google Cloud's Agent Platform can have broader access, and Claude Desktop could reuse it if the old OAuth client were shared. To prevent that, in-app Google sign-in (Claude Desktop 19.28495.1 or later) to Claude Models on Google Cloud (Anthropic managed) should get a client of its own. Its client ID and its client secret both go into the app's configuration. In the Google Cloud console, the path is **APIs & Services > Credentials**, then **Create credentials > OAuth client ID**, with application type **Desktop app**.